Late each afternoon, a crew supervisor on a cherry orchard has a pile of entries to make: tomorrow's pruning job, a tractor run, sign-off on what the crews finished today, the day's picking labels and the watering log. He would rather ask for these in a conversation than click through forms.

The agri-mcp.tcit.cl connector covers this list for farms that use AGRI, the cloud farm-management platform. Through it, Claude works directly in the supervisor's AGRI environment. He can ask Claude to review existing labor and machinery tasks and to create new ones, which handles the pruning and the tractor. He can ask it to confirm daily crew work. He can also have it register harvest tags and irrigation records. The connector needs an AGRI account, and each action runs with his own permissions.